**Q: I've always treated the `name` on an MCP prompt argument as the label users see. Is that still right?**

Only as a fallback. Earlier MCP specs did use `name` as a display name, but in the Model Context Protocol 2026-07-28 schema the `name` of a `PromptArgument` (an argument that a prompt accepts) is meant for programmatic or logical use. Text written for people belongs in the optional `title` field. When an argument has no `title`, `name` steps in as the display text. An argument declared as `{ "name": "code" }` would therefore be shown as "code", while one that also carries a `title` has a separate label for the interface.